To keep a Python greenhouse-monitoring script talking to Claude on Azure, a developer copies an access token from a terminal into a config file by hand. She wants the script to obtain its own credentials.

The Anthropic Python SDK's client for Claude in Microsoft Foundry, `AnthropicFoundry`, accepts a token provider, which supplies Microsoft Entra ID tokens. She builds one with `azure.identity` and passes it as `azure_ad_token_provider`. Entra ID authentication must first be enabled for the Foundry resource.

```python
from anthropic import AnthropicFoundry
from azure.identity import DefaultAzureCredential, get_bearer_token_provider

token_provider = get_bearer_token_provider(
    DefaultAzureCredential(), "https://ai.azure.com/.default"
)

client = AnthropicFoundry(
    resource="example-resource",
    azure_ad_token_provider=token_provider,
)

message = client.messages.create(
    model="claude-opus-5-6",
    max_tokens=1024,
    messages=[{"role": "user", "content": "Why might basil leaves turn yellow?"}],
)
print(message.content)
```

Her own resource name replaces `example-resource`. The `model` value here is the default deployment name for Claude Opus 5.6; a custom deployment name goes in its place if she chose one.